**Comparison: record, preference and attachment tools in QuickStart**

QuickStart, listed in the Claude marketplace as "AI-powered accounting" at claude.com/marketplace/plugins/quickstart, is a plugin whose tools have names built mostly from a verb and a subject. Setting three groups of names side by side shows which verbs go with which subject.

| Group | Count | Tool names |
|---|---|---|
| Records | 10 | `create_record`, `read_record`, `update_record`, `delete_record`, `list_records`, `read_record_sublist`, `get_record_model`, `get_record_apply_candidates`, `execute_record_action`, `execute_record_transform` |
| Preferences | 3 | `discover_preferences`, `read_preferences`, `set_preferences` |
| Attachments and files | 3 | `list_record_attachments`, `set_record_attachment`, `upload_temporary_file` |

The record group has the widest range of verbs: create, read, update, delete, list, get and execute. "Read", "get" and "execute" each begin two of its names. Preference tools use discover, read and set, and the attachment and file tools use list, set and upload.

Some verbs cross groups. "Read" links records and preferences through `read_record` and `read_preferences`. "List" appears in both `list_records` and `list_record_attachments`. "Set" is shared by `set_preferences` and `set_record_attachment`, and it begins none of the ten names in the record group.

Other verbs occur once in these three groups. Only `discover_preferences` starts with "discover", only `upload_temporary_file` starts with "upload", and `delete_record` is the single name that begins with "delete".